**Claude Tag deal answers: check the last activity first**

Claude Tag answers questions about a deal or account using the connected CRM record along with the channel conversation, and the record may lag behind events. A call that took place yesterday, for example, may not have been logged yet. Before passing Claude's answer on to anyone else, look at the last activity in the CRM record to see how current it is.